Two system messages appended at the same spot in a Claude API conversation can meet different fates. When the spot is immediately after an assistant turn that paused on a server-tool result, a text-only `role: "system"` message goes through, while one announcing a new or withdrawn tool gets a 400. An application holding such an announcement resumes the paused turn first and sends it once a user message, such as a `tool_result` turn, precedes it. This stricter rule covers the tool-change blocks `tool_addition` and `tool_removal` (beta `mid-conversation-tool-changes-2026-07-01`).